**I'm not paying for Claude right now, and my coworker has a Team plan. Can either of us use the Android app, or does it cost extra?**

Both of you can. In its July 16, 2024 announcement, Anthropic said the Claude Android app is free and accessible with all plans. It named Pro and Team specifically as plans that include access, and the phrase "all plans" covers users beyond those two. So the app itself carried no separate price at launch, and a Team subscriber like your coworker was covered along with you.